**A conversation about how much authentication code an AKS service needs**

Two developers are planning a Go service and a Java service on Azure Kubernetes Service (AKS). Both will call the Claude API using Entra Workload Identity.

**Priya:** I budgeted a day for a timer that renews the Anthropic access token.

**Tomás:** You can drop it. Once the Anthropic SDK is given the Microsoft Entra token through its identity token option, it does the exchange at `POST /v1/oauth/token` and runs the refresh loop. Our code only has to obtain the Entra token.

**Priya:** How does it get a current Entra token when it refreshes?

**Tomás:** Where the option takes a token provider, the SDK calls that provider again for each refresh.

**Priya:** I know the option as `identity_token_provider` from Python. What do we look for?

**Tomás:** In Go it's `option.WithFederationTokenProvider()`, and in Java it's `IdentityTokenConfig`. If other teams ask, TypeScript uses `identityTokenProvider`, PHP uses `identityProvider`, C# uses `IdentityTokenProvider`, and Rust uses `.identity_token()`.

**Priya:** That leaves the Entra request. The Java service already depends on the Azure Identity client library.

**Tomás:** Then that service shouldn't build the request itself. Use `DefaultAzureCredential` with the scope `api://<APP_ID>/.default`, where `<APP_ID>` is the client ID of the app registration for the Claude API audience, and supply the resulting token to the SDK option.

**Priya:** Does the library read different pod variables?

**Tomás:** It reads the same three that a hand-written request uses: `AZURE_FEDERATED_TOKEN_FILE`, `AZURE_CLIENT_ID` and `AZURE_TENANT_ID`. With those it handles the Entra exchange.

**Priya:** So in the Java service the library gets the Entra token, and the SDK does the Anthropic exchange and the refreshes.